**`role/*` opens a rule to the whole account**

`role/*` at the end of a `subject_prefix`, as in `arn:aws:iam::123456789012:role/*`, matches every IAM role in that AWS account. In a Workload Identity Federation rule for the Claude API this is a security risk, because any principal able to assume any of the matching roles can obtain a federated Anthropic token. The rule's `match` block should be locked to the narrowest scope that fits the use case.